**Reference card: three mismatch entries and what each one means**

Preserved thinking on Claude verifies that a replayed `thinking` block still matches its conversation prefix (system prompt, tools, earlier messages). A separate check asks whether the current model can read the block. Both report through the same response.

**`prefix_binding_mismatch`.** The harness changed something it had already sent. This entry is the only metric for harness edits.

**`model_binding_mismatch`.** The conversation moved to a model that cannot read the earlier block. Such entries are expected and unbilled, have not been a 400 in any test to date, and are not a harness bug. The reasoning is still lost, so report them in a count of their own.

**`thinking_mismatch_allowed`.** The request sent the check's header and left the behavior field (`drop_block` or `error`) unset, on a model that does not enforce by default. The model's input is unchanged, which makes production logging of these entries a record-only pass worth running before a `drop_block` replay. Read the total as a lower bound on what `drop_block` would remove.

**No error at all.** With the field unset, an edited request can come back with no dropped blocks and no 400. Default enforcement is the exception: on the 5.6 models, Claude Fable 5.2, Claude Mythos 5.2 and, on the Claude API, Vertex and Foundry, Claude Mythos 5.1, the header alone still gets the 400.

**Where to look.** On cloud platforms the response is the only place that shows the result. Each platform decides whether to forward the diagnosis header on a 200.